**Development Partner Program reference in Anthropic's Privacy Policy**

The Development Partner Program gained a reference in Anthropic's Privacy Policy through the update effective May 1, 2025. Anthropic placed the reference in Section 10 (Legal Bases of Processing). It was the one change that Anthropic listed for that date in its summary of Privacy Policy changes in the Anthropic Privacy Center.